Inline comments that flag security concerns and recommend fixes can appear on a newly opened GitHub pull request without anyone starting a review by hand. They come from an automatic review of the pull request's code changes for security vulnerabilities, triggered whenever a new one is opened. A team gets this behavior once it has configured the security review GitHub action for Claude Code, which Anthropic announced on August 6, 2025.